"Key not restricted to the organization" is a Compliance API 400 with type `invalid_request_error` and the code `api_key_not_restricted_to_organization` in `error.details.error_code`. Its message states both the condition and the remedy:

```text
The Compliance API is on for this organization and off for its parent organization, and this key is not restricted to this organization. Create a new key restricted to this organization.
```